An agent that is able to launch a workflow run but has never been told when to do so is only half configured. In the Claude Managed Agents beta, an agent that sometimes receives hundreds of documents to process needs two things for dynamic workflows. One is the capability, which comes from the `workflows` setting on the agent. The other is an instruction about when the capability applies, and workflows should not be enabled without it. That instruction is a line in the agent's system prompt.